`phases` is a field on the `workflow_run.created` event in Claude Managed Agents (beta), and it lists the phases declared for the workflow run. The same event includes `workflow_run_id`, `name` and `description`. In the C# and Go SDKs, three of those fields are capitalized as `Phases`, `Name` and `Description`. The event is delivered on the session's stream when the session's agent has dynamic workflows turned on, as are all `workflow_run.*` events.